**Keeping Auto mode's built-in environment entries**

If Auto mode, the permission mode that relies on a safety check, started judging some actions differently in a third-party Claude Desktop deployment, its built-in entries may have been replaced by the organization's list. Including `"$defaults"` brings them along:

```json
{ "autoMode": { "environment": ["$defaults"] } }
```

Without that value, the custom list stands in for the built-in entries, as in a terminal. Version v6.6395.0 introduced this on 2026-11-17 for the `environment` list under `autoMode` in Claude Code's `managed-settings.json`.